**Decision Guide: What to Suspect When a Zoom Video SDK iOS App Misbehaves**

The Video SDK iOS 5-Minute Preflight Runbook is intended for use before deep debugging begins. It lives at `skills/video-sdk/ios/RUNBOOK.md` in the partner-built Zoom plugin of Anthropic's knowledge-work-plugins GitHub repository. Following it is recommended rather than required: the runbook is an operational convention, while `SKILL.md` is the skill's entrypoint. Two of its parts, the quick probes and the fast decision tree, help narrow a problem down.

**Start with the three quick probes.** Each is a short test of one part of the integration.

1. Do token issuance and the join flow succeed once, end-to-end?
2. Do audio and video publish-subscribe operations complete with the expected callbacks?
3. Can the app leave and rejoin without leaked listener or stream state?

**Then match the symptom to the decision tree.** The tree pairs three symptoms with their likely causes.

| Symptom | What the runbook points to |
|---|---|
| The join fails immediately | An invalid or expired token, or a session field mismatch |
| Media state is stuck | A listener binding/order issue, or a permission/device problem |
| Behavior is inconsistent after an update | A version mismatch between the wrapper and the native SDK |

The first two symptoms each have two candidate causes. An immediate join failure calls for a look at both the token and the session fields, and stuck media calls for a look at both the listeners and the permissions or devices. For the third symptom the runbook names a single cause, the wrapper/native SDK version mismatch.